**The Claude Desktop sandbox in Claude for Government**

The sandbox is a dedicated local virtual machine in which Claude Desktop runs shell commands and model-written code. It serves Cowork (longer tasks with a local workspace folder) and the file-analysis steps in Chat (simple conversations). In Claude for Government, it is always the execution path for the code and shell commands Claude runs in those two modes. Code sessions, used for software development, are the exception: they run on the workstation itself rather than in the virtual machine.